Scripts, reference material, examples and assets can travel with a skill that is served over the Model Context Protocol (MCP), placed as extra files or in subdirectories of the skill's directory. None of them is mandatory, since the one file that must sit at the root is `SKILL.md`. The permission, stated at MAY level, is part of the skill format rules in the Skills Extension, SEP-2640, a Final proposal created on 2026-04-23 that follows the Agent Skills specification.